**Fast enough and capable enough for a CI fix-it bot**

Lint failures pile up at a small fintech startup, and an engineer wants a bot that opens a fix for each one. Every job is narrow: one file, one error, one patch. A slow answer blocks the pipeline, and a careless one wastes reviewer time.

Claude Sonnet 5.6, model ID `claude-sonnet-5-6`, fits this job. It offers the best combination of speed and intelligence for well-scoped coding, agent, and enterprise workloads.

If the prototype ran on Claude Sonnet 5.5, the effort level needs attention. Claude Sonnet 5.5 defaults to `high` effort, while Claude Sonnet 5.6 defaults to `medium`. Staying at `high` requires setting it explicitly. An effort level doesn't mean the same amount of thinking on each model, so the engineer should test several levels on real lint failures.